A workspace with Anthropic Human Review turned off can't be used for App Attest, and the workspace chosen to pay for an iOS or macOS app's Claude API usage can't be swapped later. That one workspace is selected at registration, along with a name, the Apple Developer Team ID and between one and 32 bundle IDs. Registration takes place in the Claude Console at `platform.claude.com/keys/app-integrations`, the App integrations page, through the **Create app integration** button.